To mark certain days and times as reserved for something other than Claude, a user selects days of the week by clicking them and then picks when the window starts and ends. This is done on the web or in Claude Desktop at Settings > Wellbeing, or at Settings > Time and focus for the older layout. The section to use is labeled Quiet hours, a beta control for Free, Pro, Max, and Ultra plans.